The treasurer of a sailing club lets an agent update mooring assignments and fees, on one condition: she personally signs off on each action. The volunteer developer picked the setting where the server judges each call, expecting it to forward everything to her, yet some changes went through unseen.

In Claude Managed Agents (beta), that setting is the `auto` permission policy. Under `auto` the server may allow a call, deny it, or ask you, so a call can run with no human approval. When a person has to approve every call, the policy is `always_ask`, which makes each call wait. Set it on each toolset entry; this Python example covers the club's MCP server tools:

```python
{
    "type": "mcp_toolset",
    "mcp_server_name": "moorings",
    "default_config": {"permission_policy": {"type": "always_ask"}},
}
```

Here `moorings` must match a server's `name` in `mcp_servers`.